**Q: The info is already in the files I'm tuning for our Claude app, yet eval cases still fail on it. And one language lags no matter which feature I work on. What's going on?**

Both symptoms point to "structural" failures, one of the root-cause buckets used when an eval hill-climb stalls. Three tells identify the bucket. The content exists in the artifact you are tuning but the model didn't reach it. The same review finding recurs from round to round. Or one dimension, such as a language or a provider, underperforms regardless of which feature you target. You are seeing the first and the third. The response is to reorganize the artifact rather than add content.